**Q: My understanding is that the AI Governance plugin tracks provider versus deployer per system rather than once for the whole company. Right? And where do I edit that?**

That's correct. The practice profile of the `ai-governance-legal` plugin, from Anthropic's claude-for-legal repository, has an AI system inventory that records, for each system, its role (provider, deployer and so on) and its tier under the EU AI Act. The inventory appears among the groups that `/ai-governance-legal:customize` lists when it maps your profile, but it also has a dedicated editor:

```
/ai-governance-legal:ai-inventory
```

The customize skill itself points users to that command for inventory editing.